On a long flight with no internet, Dagny keeps editing her Claude Code mod, a plugin whose hooks run when events such as tool calls happen. Her usual check is to open a session, ask Claude to do something, and watch whether the mod reacts. That routine is slow, and she wants something she can run right now.

The `claude plugin test` command fits, because it runs a mod's automated tests from the shell with no session, no sign-in, and no network. She runs it from the mod's own directory, here `first-mod`:

```bash
cd first-mod
claude plugin test
```

Each test fires the events her hooks handle and checks what the hooks did. The output names every test and says whether it passed. Mods need Claude Code v2.1.287 or later.